A middle school IT coordinator gets two opposite requests in one week. The computer science teacher wants coding tools, while the principal would prefer that new staff begin with a smaller set of options. His stopgap is an email asking people to avoid certain things, which enforces nothing.

Roles solve this. His school runs a Claude for Teachers organization, the free Claude Enterprise organization available to US K-12 schools and districts. In Organization settings, an admin manages members and assigns roles, and a role controls three things for each teacher: which features, which models, and which connectors that teacher can use. He can therefore give the computer science teacher a role with broader access and give new staff a narrower one. Connectors need deliberate attention, because none are on by default. The members here are educators only, since student accounts aren't part of Claude for Teachers.